**Getting Claude to work through a task in order**

To have Claude approach a hidden talent story methodically, the prompt can walk it through the planning. First it brainstorms 3 talents that would create dramatic tension, then selects the most interesting one. Next it outlines a pivotal scene revealing that talent, and finally it brainstorms 3 types of supporting character who could heighten the impact of the discovery. A numbered sequence like this is called process steps in the Claude with Amazon Bedrock course on Claude Academy.